**Same repository, yet Claude Code calls it a different source**

Rafael pasted his company's GitHub link from the browser to register its add-on catalog in Claude Code. He was told the source doesn't match his settings, although both point at the same repository.

The catalog is a plugin marketplace, and his `extraKnownMarketplaces` setting already declares it with this `source` object:

```json
{ "source": "github", "repo": "acme-corp/claude-plugins", "ref": "v1.2.0" }
```

Claude Code counts two sources as matching only when they have the same type and the same value in every field. Rafael's attempt differs in two ways. He gave an `https://github.com/` URL, which Claude Code records as a `git` source, while the entry's type is `github`. The entry also sets a `ref` that he didn't pass, which counts as different too. The matching form is `/plugin marketplace add acme-corp/claude-plugins#v1.2.0`.